**Length and format of "Model Context Protocol: Advanced topics"**

The Claude Academy course "Model Context Protocol: Advanced topics" is made up of 11 lessons and takes about 1.5 hours. It contains 1 quiz, and it awards a completion badge. The course teaches advanced features of the Model Context Protocol (MCP), including sampling, notifications, and roots.